# The Config page at two levels in Claude for Government

The admin portal of Claude for Government has a Config page at the tenant level and a Config page at the organization level. A tenant administrator works at the first of these levels and an organization owner works at the second. For the organization owner, Config is the place to set product settings, and with them product behavior, for everyone in the organization.

The two levels don't have separate catalogs of options. The Config page works the same way at both, and the list of settings is identical. A person who has learned the page as an organization owner will find it familiar at the tenant level, and a tenant administrator and an organization owner who discuss a setting can both find it in their own list.

A shared list doesn't give an organization owner control over every item on it. Some settings on the organization-level page can carry the marking **Locked by your tenant**. Only a tenant administrator can change a setting with that marking, so the organization owner cannot, even though the setting appears on the owner's own Config page.

Three questions therefore describe any setting that an organization owner looks at on the Config page:

- **Whom does the page cover?** Everyone in the organization.
- **Does the tenant level list the same setting?** Yes, since the lists match.
- **Who can change it when it is marked Locked by your tenant?** A tenant administrator only.